**I uploaded a 240-page annual report PDF, and Claude quotes the text fine but can't tell me anything about the charts. It handled charts in a shorter PDF last week. What changed?**

The page count did. Claude analyzes both the text and the visual elements, such as images, charts and graphics, in uploaded PDFs of 100 pages or fewer. Once a PDF runs from 101 to 1000 pages, Claude processes its text only and doesn't analyze the visuals. At 240 pages, your report falls in the text-only range. To have the charts analyzed, give Claude a PDF of no more than 100 pages that contains them.